`/etc/claude-desktop/org-plugins` is the Linux folder for organization plugins, which Claude Desktop v18.35363.2 (2026-12-04) added on Linux for third-party deployments. Administrators placed plugins in that folder, and the app installed them. In the same release, organization plugins with read-only folders began to install on macOS and Linux too.